A technical writer who edits documentation in git asks Claude to clear out local branches that no longer exist on the remote. She is unsure whether she has any, and she wants to know what she will hear back in either case.

With the `clean_gone` command in the commit-commands plugin (anthropics/claude-plugins-official), both outcomes are covered. When branches are marked [gone], which means deleted on the remote but still present locally, the command tells Claude to provide feedback on which worktrees and which branches were removed. When no branch carries the [gone] mark, it tells Claude to report that no cleanup was needed. The writer ends up with either an account of what was removed or a statement that there was nothing to clean up.